**Organization-level block messages in Claude Code**

Claude Code classes the following messages as authentication errors:

- `This organization has been disabled`
- `Your ANTHROPIC_API_KEY belongs to a disabled organization`
- `Your organization has disabled API key authentication`
- `Your organization has disabled Claude subscription access`
- `Claude Code has been disabled for your organization`

All five describe a block at the organization level: the organization itself, one way of authenticating, or Claude Code as a whole is disabled. They apply across the CLI, the Desktop app and cloud sessions.